Proxy errors are one of two things that a Claude Enterprise MCP tunnel's proxy (`mcp-proxy`) can log when it routes a request to your MCP server, and they cover `421` and redirects. The other possibility is a `request completed` line carrying your server's status. If you see a `404`, a wrong path in the connector URL can be the cause. Routing is the third point of failure to check, after the connection and the TLS handshake.